Lena has just installed Claude in her company's Slack, and the colleague who requested it is waiting for "a code" before he can go on. She sees none on the install screen.

The code pairs the Slack workspace with his Claude organization for Claude Tag, and Claude returns it on request. Lena can post this in a channel, with no other text:

```
@Claude connect
```

She should pick a channel that belongs to just her workspace, because Claude can decline to reply in guest and shared channels. Alternatively, she can send this on its own in a direct message with Claude:

```
connect
```

She gives the returned code to the colleague setting up Claude Tag. It expires after 15 minutes, so it is best requested when he is ready to use it.